The company sign-in gateway at a sheet-music publisher was extended to cover every internal hostname, including the trace collector. Unknown callers now get a `302` pointing to a login page. Soon after, traces from the publisher's Claude-based catalog search stopped completely.

The cause is a rule for OpenTelemetry destinations, which are the endpoints that the Claude API exports spans to. The API doesn't follow redirects. When the endpoint answers a delivery with any `3xx` redirect, the API disables that destination. The other automatic trigger is slower: every delivery fails for 24 hours.

In the Claude Console, the **Delivery** column shows **Disabled**, and hovering over it gives the reason. The developer must make the configured URL accept deliveries without redirecting, check with **Send test**, and click **Enable**. Spans dropped while the destination was disabled aren't sent afterward.